**Why half-written text isn't in `content`**

Suppose Claude finishes a `thinking` block and then reaches `max_tokens` in the middle of its text. In the paused response, only the thinking block appears in `content`, since that field is for complete blocks. The partial text shows up as an `incomplete_text` item under `incomplete_content`. A token representing the unfinished block sits in `stop_details.resumption`, whose type is `available`. This layout belongs to Resumable Messages, the Claude API's beta feature for continuing long responses.